A newsroom developer connected an internal photo-archive service to Claude through the Claude Console. An editor then opened claude.ai, looked through the connectors, and reported that the archive was missing.

Nothing is broken. The developer built an MCP tunnel on Claude Platform, a research preview feature that links a workspace to private Model Context Protocol (MCP) servers. Tunnels created through the Console do not appear as connectors in claude.ai; that use needs a separate MCP tunnel in Claude Enterprise.

The Console tunnel serves Claude Managed Agents and the Messages API. The archive's MCP server becomes reachable from both once the tunnel is active, which takes two conditions:

1. It has an active CA certificate.
2. The tunnel stack, meaning the cloudflared connector and Anthropic's proxy running in your network, is connected.

The developer should verify those two conditions and test from an agent or an API request.